**Q: What deadlines does Claude's IP legal plugin track when someone sends us a cease-and-desist?**

The `/ip-legal:cease-desist` skill, part of the ip-legal plugin in Anthropic's claude-for-legal repository, handles incoming letters in its receive mode (`--receive`). Step 5 of that mode, deadline triage, tracks three kinds of date. The first is the deadline that the sender stated in the letter. The second is the recipient's own internal decision deadline. The third group is legal deadlines: the statute of limitations on any underlying claim, contractual cure periods, and forum-specific timelines. All three appear under the Deadlines heading of the triage memo that the skill writes afterward, and the legal deadlines are listed there with dates.